**Name who does the work when asking Claude Sonnet 5.6 for durations**

A project-planning feature that hands Claude Sonnet 5.6 a task, such as refactoring a module, and shows the estimated duration to human developers may display a figure that wasn't meant for them. State in the prompt who will carry out the task, and request a timeline if you need one. The reason lies in the model's time estimates, which usually assume that Claude Sonnet 5.6 performs the given task itself.